**Q: What's the public interface of `CommandHandler` in the Zoom plugin's Windows command channel example, and what does its header pull in from the SDK?**

`CommandHandler` is the wrapper class for custom messaging in the Zoom Video SDK for Windows example of the Zoom plugin, in Anthropic's knowledge-work-plugins repository. Its header includes `zoom_video_sdk_interface.h` and uses the line `USING_ZOOM_VIDEO_SDK_NAMESPACE`. Besides a constructor that takes an `IZoomVideoSDK*`, it exposes six methods: `SendToAll` and `SendToUser` for sending, `IsConnected` for connection status, `OnCommandReceived` and `OnConnectResult` for events forwarded by the delegate, and `SetMessageHandler` for registering the application's callback. That callback has the type `std::function<void(IZoomVideoSDKUser*, const std::wstring&)>`, declared like this:

```cpp
using MessageCallback = std::function<void(IZoomVideoSDKUser*, const std::wstring&)>;
void SetMessageHandler(MessageCallback callback) { m_callback = callback; }
```